**Q: New to the Anthropic C# SDK. Is there one exception type I can catch for SDK errors, or do I have to list them all?**

One type covers the family. Everything the SDK throws on its own behalf derives from `AnthropicException`, in the `Anthropic.Exceptions` namespace, so a single clause catches service errors, transport failures, invalid data and client-side configuration problems.

```csharp
using Anthropic.Exceptions;

try
{
    var message = await client.Messages.Create(parameters);
}
catch (AnthropicException e)
{
    Console.WriteLine(e);
}
```

Here `client` is an `AnthropicClient` and `parameters` is a `MessageCreateParams`. A few cases deliberately fall outside this clause: argument errors (`ArgumentNullException`/`ArgumentException`), operations a platform client can't offer (`NotSupportedException`), and cancellation or client-side timeouts (`OperationCanceledException`/`TaskCanceledException`).